**Lifecycle of a direct telemetry endpoint in a Claude apps gateway policy**

An administrator of the Claude apps gateway can point sessions signed in through `/login` at an OpenTelemetry collector directly, bypassing the gateway's relay, by setting `OTEL_EXPORTER_OTLP_ENDPOINT` in a managed policy's `env` block. On machines with Claude Code v2.1.265 or later, the endpoint passes through these stages.

**Stage 1: approval.** Claude Code shows each developer the security approval dialog before applying the endpoint in an interactive session. This happens when the endpoint is first added and again when the policy changes it, so moving to a new collector address prompts developers once more.

**Stage 2: validation.** Before exporting a signal directly, Claude Code checks the endpoint. Its URL checks include these outcomes:

| Value | Result |
| - | - |
| `https://otel-collector.example.com:4318` as the base endpoint | Passes; the signal path is appended |
| `http://` to a non-loopback host | Relay |
| A URL with a query or fragment | Relay |
| The gateway's own host | Relay, with its session token |
| `OTEL_EXPORTER_OTLP_METRICS_ENDPOINT` without `/v1/metrics` | Relay for metrics |

The final path must end in `/v1/<signal>`. Per-signal variables are used exactly as written, so they need that full path. Plain `http://` is allowed only for a loopback address.

**Stage 3: export.** Each signal that passes the checks goes to the collector over OTLP/HTTP, and a signal that fails stays on the relay.

**Stage 4: end.** Signing out, or signing in to a different gateway, halts exports to the collector. Claude Code drops any batches still waiting instead of sending them.